**Fallback works in our main chat flow, so why do users see refusals after clicking "regenerate"?**

*Our app runs on Claude Fable 5 with fallback to Opus 4.8. Normal messages fall back fine. The regenerate button just shows a refusal, and I'm stumped.*

The likely cause is that your regenerate feature builds its own API request and leaves out the fallback configuration. Retry buttons, message regeneration and tool-use continuations commonly construct requests separately from the main path, and each can drop the setting silently. Because each call must include the fallback configuration, a call without it returns the Fable 5 refusal instead of moving to Opus 4.8.

Go through every code path that assembles a request, and set the fallback explicitly at each entry point rather than trusting that it carries over.